Suppose an engineer has just set a Cloud Storage bucket for a Google Cloud project with the beta data controls API on the Claude API and has done nothing further. At this point Enterprise Frontier Safeguards (EFS), which is in beta on Google Cloud's Agent Platform, is not yet using that bucket. The remaining action, described in the setup guide supplied by the Anthropic account team, is opting the project in.